Five measures of a TV campaign can be requested from Claude in conversation: spend, reach, completion rate, conversions and return on ad spend, abbreviated ROAS. Five breakdowns are available for them, namely campaign, channel, creative, geography and device. Claude can also help the advertiser notice what changed so that a response comes quickly. This reporting becomes available when Vibe.co, a self-serve streaming TV platform, is connected to Claude.